**Questions owners might ask about the seo-ai-visibility skill's page rewrites**

These answers describe what the content rewrite guide in Anthropic's small-business plugin tells Claude to do under the seo-ai-visibility skill.

**Where do the FAQ questions come from?**
They come from what the owner really gets asked, gathered from email, the inbox, quote requests and reviews. The guide favors pages built around real questions because customers now ask them out loud, which makes the format work for people and machines alike. It warns that made-up FAQs read as made up.

**Will every town I serve get a page?**
Not automatically. The guide wants real local pages or none at all. It describes ten pages with the town name swapped as duplicate content, discounted by search engines and uninformative to assistants.

**What qualifies a town for its own page?**
The page needs something true and particular to that town. The guide's examples are the buildings served there, how quickly the shop can respond, a job done locally, or a permit or code specific to the place. Towns without such detail are listed on the main service-area page, which the guide prefers to a thin page.

**What will I be asked to confirm?**
The skill tells Claude to send one batched request and then write. The guide's sample covers the current tune-up price, an emergency response time the owner will stand behind, towns the business will and will not drive to, and the license number. It also raises conflicts, such as an About page saying 2009 while the footer says 2011, or Saturday hours that differ between the site and the Google listing.

**What happens if I skip one?**
The skill has Claude leave a visible gap, such as "PRICE TO CONFIRM", in place of a guess. The guide rules out an invented price on a live page.